**Does proving a hostname for Linked billing work upward and sideways too, or only downward?**

Only downward. For a Linked billing app (Claude Platform OAuth, in beta), the app's domain is the hostname of its homepage with any leading `www.` removed. A proven domain covers itself and its subdomains, and it stays proven. A homepage on `app.example.com` has the domain `app.example.com`, so it doesn't cover a redirect URI on the sibling `auth.example.com`. A homepage on `example.com` covers both of those hostnames. So does `https://www.example.com`, because dropping the `www.` gives the domain `example.com`. If your product and your sign-in callback sit on sibling subdomains, put the homepage on the parent domain before you publish.